The Code Modernization plugin for Claude Code includes eight agents: `legacy-analyst`, `business-rules-extractor`, `architecture-critic`, `security-auditor`, `test-engineer`, `version-delta-analyst`, `uplift-migrator` and `scaffolder`. The plugin's commands invoke them, and they can also be invoked directly. Two of them, `uplift-migrator` and `scaffolder`, write only inside their own unit's directory.